**Filling in a retention setting for our Claude-on-Bedrock activity logs. What number, and why?**

Use 30 days or more. Anthropic recommends logging your Claude activity on Amazon Bedrock on at least a 30-day rolling basis, so the most recent 30 days are always covered. Treat that figure as a floor, since a longer window also meets the recommendation. The window serves two purposes: it lets your team understand how it's using Claude, and it gives you records to examine when you investigate potential misuse. The records themselves can come from Bedrock's invocation logging service, which logs prompts and completions. Turning that service on gives neither AWS nor Anthropic access to your content.